When a user has workbooks and slide decks open at the same time, what Claude does in the spreadsheet can draw on what is going on in the presentation, and the reverse also holds. This works because the complete conversation context is shared over every open file. Anthropic introduced the behavior for its two Microsoft add-ins, Claude for Excel and Claude for PowerPoint, and announced it in an article titled "Advancing Claude for Excel and PowerPoint."